**Over a dollar or under three cents for one request**

One request on a cached conversation of 101,000 tokens can cost more than a dollar or under three cents on the prompt side, depending on how a change is made. Anthropic's October 2026 Claude Messages API test, at list prices with the 5-minute prompt cache, shows the gap. Changing effort cost $0.025 USD per-message against $1.02 USD at the top level. Adding text cost $0.026 USD as a mid-conversation system message against $1.26 USD as a system prompt edit. These values are for Claude Fable 5.1.